The OKX-Global-ATK-Simple plugin, which gives Claude read-only access to the OKX crypto exchange, lists five earn tools: `earn_get_fixed_order_list`, `earn_get_flash_earn_projects`, `earn_get_lending_history`, `earn_get_lending_rate_history` and `earn_get_savings_balance`. Its tool list in the Claude marketplace also includes one tool named `event_browse`.